**Tool results that disappear without notice**

If an agent on Claude Opus 5.5 waited for an advance warning before saving important tool output, that pattern no longer holds on Claude Opus 5.6, where older results can be cleared with no warning to the model. Test that the agent records what it needs in time, since the API may raise no error over this. The clearing comes from context editing, which is in beta.